Claude Code also had web search available as of Anthropic's May 7, 2025 announcement, which brought the latest information from the web into development workflows. With web search enabled, Claude Code could access current API documentation, technical articles, and other information on development tools and libraries. Anthropic called this particularly valuable when working with new or rapidly evolving frameworks, troubleshooting obscure errors, or implementing features that require version-specific API references.